**Q: I replied to a Code Review finding explaining why it's fine, but the follow-up review still lists it as open. How do I clear it?**

Resolve the finding's thread. Replying to it is not enough: resolving the thread is what stops later reviews from counting the finding as open. The Claude Code 2.1.268 release notes (September 10, 2026) added a note saying this to Code Review follow-up reviews, placed under the list of still-open findings. You can keep your reply as the explanation, but mark the thread resolved as well so that subsequent reviews stop treating the finding as open.